A tutoring app on Claude Sonnet 5.5 rewrites its system prompt as a lesson advances and resends the conversation with earlier thinking blocks included. Some requests go through. Others fail with a 400 from the Claude API saying ``Invalid `signature` in `thinking` block. The block is bound to a different conversation.``

This is the preserved-thinking history-editing check, which also covers Claude Sonnet 5.5 thinking blocks. A request fails it when the system prompt, tool list or an earlier message changed after a block was produced. With `prefix_mismatch_behavior` unset, such a request on Claude Sonnet 5.5 might or might not get the 400.

Retrying the same body never clears the error. One remedy is resending with `thinking.block_binding.prefix_mismatch_behavior: "drop_block"` under beta `thinking-binding-controls-2026-08-01`, available on the Claude API. Claude Sonnet 5.5 accepts `block_binding` only with thinking on.